A `no_bid` result does not block quoting in the Claude for Manufacturing plugin: `quote-build`, the skill that handles costing, goes ahead if the estimator tells it to, because the result only recommends. The estimator's confirmation of the bid/no-bid call forms the second gate of Chain 1. No costing step comes before it, but the customer questions do, on the reasoning that deciding well often requires them to be out already. The recommendation and this gate are defined in the `customer-inquiry-intake` skill.